**Two different lifecycles in MCP**

Tomás is writing onboarding notes for junior engineers who build Model Context Protocol (MCP) clients. His draft puts "Final" and "Removed" in one list of statuses, and a reviewer says that he has mixed up two things.

The reviewer is right. The MCP feature lifecycle policy governs individual features of the MCP core specification: protocol messages, capabilities, transports, schema types, and normative behavioral requirements. Each of these is Active, Deprecated, or Removed. The terms Draft, Current, and Final describe revisions of the specification document itself, and that revision lifecycle is defined separately in the MCP versioning guide.

Tomás should split his notes into two lists. A question about whether a particular transport is being retired belongs to the feature lifecycle policy. A question about the status of a whole revision belongs to the versioning guide.